**Claude's connectors for creative tools**

Claude's creative-tool connectors are links between Claude and the software that people already make things in. Anthropic announced them in the Claude changelog under the title "New connectors for Blender, Adobe, Ableton, and other creative tools." The announced set covers Ableton, Adobe for creativity, Affinity by Canva, Autodesk Fusion, Blender, Resolume Arena and Wire, SketchUp, and Splice. The entry is filed under the Plugins feature and the Design department.